**Replacing a spinner with named stages**

Users of a lease-comparison tool for property managers stare at a loading spinner while many agents read documents. They keep asking how far along the job is. The developer considered guessing progress from elapsed time.

The job is a workflow run in Claude Managed Agents (beta), meaning the execution of a program that an agent wrote to run many agents. A workflow can divide its work into phases. A phase is a named stage of the run, such as "Read the contracts" or "Reconcile the findings." You follow a run's progress by its phase events, which arrive on the session's event stream. The developer can take the run's phases from `workflow_run.created` as it starts, then update the display as phase events come in. Each workflow has its own phases, so the labels should come from the events.